An SDK maintainer finds that a merged Model Context Protocol (MCP) conformance test seems to contradict the specification, and the failure threatens his pass rate. He complained in a chat channel and assumed that the test would stop counting.

A complaint is not enough under SEP-2484 (created 2026-03-27, status Final), which defines conformance test disputes. He opens an issue in the conformance repository and cites the specific spec text that the test contradicts. Filing the issue does not change the test's standing either: the test is considered disputed only once a conformance maintainer applies the `disputed` label. From then until the dispute is resolved, the test does not affect tier assessments under SEP-1730 (SDK Tiering), where Tier 1 requires a 100% pass rate and Tier 2 requires 80%.